**Here's an odd one. We resolved a placeholder last week because the attestation had dropped out of the Security posture results on the Compliance API, and today it's back with the same `attested_at`. New placeholder?**

Reopen the one you already have. This applies to a row 10 placeholder in the daily Security posture check, the record that stands in when the endpoint shows an `attestation` but your SIEM store has no matching Activity Feed activity. It is keyed on the control and `attested_at`, and it resolves after two runs in a row without the attestation. If that attestation shows in the response again, the same placeholder is reopened, and its `status` and `state` are updated on each run that shows it.